Transcripts, tool results and large artifacts appear as links on a custom hillclimb results page, which reports the round-by-round improvement of a Claude app against an eval. Inlining them would multiply their size by cases x reps x rounds, where reps are repeated runs of a case, and the page would balloon. The one artifact shown inline is the one the grade depends on. A side-by-side transcript view is an extra, built when the user asks for it.